The config file for a subtitle-translation tool holds a model string that someone pasted from an old blog post, next to a comment guessing how much text fits in one request. Bao now has to feed in full-season scripts and trusts neither line.

Both values can be checked on a single Claude Platform page, Models Overview:

```
https://platform.claude.com/docs/en/about-claude/models/overview.md
```

For every Claude model, the page gives the current model ID (the identifier that names the model in an API call), the context window (how much the model can take in at once), the pricing and the comparative latency. Bao can copy the exact ID from there, replace the guessed comment with the listed context window, and see in the same visit how the alternatives compare on price and speed.